**Q: My understanding is that when in-house lawyers at an investment firm have Claude draft answers about fund documents, a lawyer still checks the draft. Is that right?**

That matches what Anthropic's guide "The AI investment firm" describes. When the business has questions about fund documents, counsel ask Claude to draft the answers, and those drafts are written for counsel to review. The guide names one other request that legal counsel bring to Claude: reviewing trading and deal agreements and side letters. So the legal uses it introduces are agreement review, side-letter review, and draft answers to the business's fund-document questions, with counsel reviewing those drafts.